Removing content through the Compliance API takes more than read access. A Compliance Access Key created with `read:compliance_user_data` can access the content endpoints, but deletes call for one further scope on the key. When the primary owner or an organization owner creates the key in claude.ai for an integration that both retrieves and deletes content, they include `delete:compliance_user_data` too. Creating such a key is not possible for a standalone Claude Console organization, which has no parent organization.